**Can I reuse one role enum for both the request and the response of Create Workspace Member? I assumed they were identical.**

They differ by one value. In the Claude API's beta Create Workspace Member endpoint, the returned `BetaWorkspaceMember` object has a `workspace_role` field of type `BetaWorkspaceRole`, with five possible values: `"workspace_admin"`, `"workspace_billing"`, `"workspace_developer"`, `"workspace_restricted_developer"` and `"workspace_user"`.

The request parameter of the same name uses `BetaNoBillingWorkspaceRole`, which leaves out `workspace_billing` because that role cannot be assigned through this request. Define two enums: a five-value one for parsing `BetaWorkspaceMember` objects, and a four-value one for what you send. A single shared enum would either let callers submit a forbidden role or fail to cover the full response type.